**`/advisor` and `/reload-plugins` in headless Claude Code sessions**

`/advisor` received a text form in Claude Code 2.1.260 (September 3, 2026) for the desktop app, Remote Control and other headless sessions, meaning `-p` and Agent SDK sessions. It had three spellings:

```
/advisor
/advisor <model>
/advisor off
```

`/reload-plugins` was added to headless sessions in the same version, so it began to appear in the command lists of Claude Code Desktop and the SDK.